**Q: Does a customer who gets a quote from the Claude for Manufacturing plugin see the spread on the machine hours? I assumed it stays internal.**

A: Your assumption is right. In the plugin's quote-build skill, every operation gets three figures, low, expected and high, and it gets them for setup and for run separately. Setup is a cost per job, in hours, and run is a cost per piece, in minutes. That range appears on the internal cost sheet only; the customer quote carries prices. Each bound also has to name what produced it, so an estimator reading a low or a high can see whether it came from a recorded work order, a second calculation method or a stated assumption.